An account manager, Rafael, shares a channel with a supplier's staff. He tried to check on Claude's progress there using a shortcut that works in his internal channels, and it didn't run. Someone from the supplier also asked why they couldn't silence Claude in a thread.

Both are limits of Claude Tag commands in a Slack Connect channel, which is a channel shared with another company. Commands are exact `!` words sent right after `@Claude`, and only five work in such a channel: `!help`, `!mute`, `!unmute`, `!restart`, and `!fast`. The progress check `!status` isn't among them. People from the other company can use only `!help`.

If a thread needs quieting, Rafael or a colleague from his own company who can message Claude there sends this inside the thread:

```text
@Claude !mute
```